**Zoom Meeting SDK for Web: features supported on every platform**

The Zoom Meeting SDK for Web supports a large set of features on Chrome, Firefox, Safari, Edge, iOS/iPadOS and Android alike. For audio, these are sending and receiving audio plus PSTN call in and call out. Among meeting features, they are breakout rooms, waiting room, in-meeting chat with file sending, cloud recording, closed captioning, live transcription, live translation, RTMP live streaming and webinar Q&A. The browser support reference in the partner-built Zoom plugin for Claude marks each of them supported on all six platforms.